**Q: One bad field inside our managed `permissions` block: is the whole block gone in Claude Code?**

From Claude Code v2.1.282 on, it isn't. Four managed settings blocks are repaired field by field instead of being dropped whole: `permissions`, `autoMode`, `worktree` and `attribution`. A lock inside one of them that holds an invalid value reads as its restrictive value. `permissions.disableBypassPermissionsMode`, the key that turns off `bypassPermissions` mode, is such a lock. An invalid `permissions.defaultMode` reads as `default`. One related effect to know about: if the `deny` or `ask` list in `permissions` can't be read at all, Claude Code withholds `allow` and `additionalDirectories` until it can.